`authorization_check_inconclusive` and `authorization_check_unavailable` are both HTTP 503 error codes of the Claude Messages API (`POST /v1/messages`), but they call for opposite handling. The first means that a required authorization check could not be completed and that retrying will not help, so contact Anthropic support. The second means that one of the organization's approvals from Anthropic could not be read right now and nothing was done; retry, after the `Retry-After` delay if the response gives one.